`stream: true`, passed to the beta `client.beta.messages.toolRunner` in the Claude TypeScript SDK (`@anthropic-ai/sdk`), makes the runner yield one message stream per tool runner iteration. Each of those streams is itself async-iterable and yields that iteration's events, so the consuming code has two nested loops. Here `getWeather` is a tool made with `betaZodTool`.

```typescript
const runner = client.beta.messages.toolRunner({
  model: "claude-opus-5-6",
  max_tokens: 64000,
  tools: [getWeather],
  messages: [{ role: "user", content: "Is it warmer in Oslo or Madrid?" }],
  stream: true,
});

for await (const messageStream of runner) {
  for await (const event of messageStream) {
    console.log(event.type);
  }
}
```